The social-content-engine skill in Anthropic's small-business plugin gives Claude a three-part procedure for getting a Shopify product image into Canva. Claude is to upload from the Shopify image URL, poll the upload job until it succeeds, and record the asset ID that comes back. Recording the ID matters because, as the skill states, it is the only value an autofill image field accepts.